**Freezing a memory store for good**

Retiring a Claude Managed Agents memory store (beta) without deleting it means blocking further writes and keeping new sessions from attaching it. That state cannot be undone, because the platform offers no way to return the store to active use. The operation that produces it is archiving, which the Python SDK performs as follows, with `store` standing for the memory store being retired:

```python
client.beta.memory_stores.archive(store.id)
```